**Q: I've been putting every bit of API documentation straight into SKILL.md so it's all in one place. Isn't that how a Claude skill should be built?**

Anthropic's guide to building skills for Claude advises otherwise. Under the practice it calls progressive disclosure, SKILL.md stays focused on the core instructions. Detailed documentation moves to the skill's optional `references/` folder, and SKILL.md links to it. For your skill, the steps of the workflow would remain in SKILL.md, while the long API material would go into a file such as `references/api-guide.md`, with a pointer to it in the instructions. The guide describes progressive disclosure as a three-level system whose first level is the frontmatter metadata, which gives Claude enough to know when a skill should be used without loading all of it into context.